**After every turn I call `sessions.retrieve` to see what my Managed Agents session cost. Is there a way to skip that extra request?**

Read it from the event stream. In Claude Managed Agents, the stream sends a `session.usage` snapshot whenever the session settles into idle. The snapshot carries cumulative token counts, the tracked `list_cost` and the configured budget, so the cost is known as the turn ends. In Python (`anthropic>=0.121.0`), for a session created with a budget:

```python
BETAS = ["managed-agents-2026-04-01"]
with client.beta.sessions.events.stream(session.id, betas=BETAS) as stream:
    for ev in stream:
        if ev.type == "session.usage":
            print(ev.usage.list_cost.amount, ev.budget.max_list_cost.amount)
        elif ev.type == "session.status_idle":
            break
```

Both amounts are integer strings in cents.